# Forum answer: list downloads work, but updating the user profile fails

> My Python script downloads Anthropic's eligibility list without trouble. Marking an end customer as eligible for zero data retention (ZDR) with the same client fails. What differs?

Most likely the beta. For the list requests, the SDK and CLI send `platform-efs-attestation-2026-11-05` on your behalf. For the profile update (`POST /v1/user_profiles/{id}`) you supply it, and leaving it out gives a `400`:

```python
client = anthropic.Anthropic()

profile = client.beta.user_profiles.update(
    "uprof_011CZkZCu8hGbp5mYRQgUmz9",
    policy_attestations={
        "efs_edc_20261119": {
            "type": "list",
            "eligibility_list_id": "elst_011CZkZEw1jJdr7oATSiWoB2",
        },
    },
    betas=["platform-efs-attestation-2026-11-05"],
)
```

Swap in your own IDs. Don't add any beta whose name begins with `user-profiles-`, and send the same beta header when you retrieve the profile to read the mark. The update touches only `efs_edc_20261119` and leaves other `policy_attestations` keys alone.

If the beta is already there, look at the value you sent:

- With `"type": "list"`, the `elst_` ID must be the version you matched the customer against. A `400` follows if it isn't published or has been retired.
- `{"type": "policy"}` is for a customer who meets criteria that Anthropic approved in writing. An organization that has to name a list version gets a `400` for it.

The remaining failures concern access. A `400` can also mean that your organization has no access to the list. A `403` has two possible causes: the credential is below the developer role, or the organization can't mark end customers. For the second, confirm that the Platform Zero Data Retention terms were accepted and that the credential belongs to the organization serving those customers. A `503` says that Anthropic couldn't check your access, so send the request again.